Getting from a written product spec or tech spec to work that Claude Code can implement calls for concrete tasks. One skill in the Claude marketplace's Notion Memory plugin is built for that step: per the listing, it takes spec pages and divides them into detailed implementation plans containing clear tasks and acceptance criteria, with the tasks created in Notion. Its name is notion-spec-to-implementation.